Claude Code's `statusLine` setting, which renders a line below the prompt from your own command, is an object. It has `type` set to `"command"` and a `command` string. Three more fields are optional:

- `padding`: spacing, given as a number of characters.
- `refreshInterval`: periodic re-runs of the command, given in seconds, with a minimum of `1`.
- `hideVimModeIndicator`: a Boolean that hides the built-in vim mode indicator, for scripts that render `vim.mode` themselves.

This example sets `padding` and needs `jq` and a shell:

```json
{
  "statusLine": {
    "type": "command",
    "command": "jq -r '\"[\\(.model.display_name)] \\(.context_window.used_percentage // 0)% context\"'",
    "padding": 2
  }
}
```